**An admin marked a control Failed, but the Security posture response has no attestation object. Did it save?**

A `null` `attestation` is normal here. When your newest stored Compliance API activity is `attested`, `changed`, or `renewed` as Failed (`control_failed`), the daily check rates it Expected, with nothing to compare, if `attestation` is `null` and `status` is one of these:

- `failed`;
- any status that the automatic check gives;
- `not_attested`, but only from the end date on, which is `review_date` in UTC.

One follow-up applies: from the end date on, act once when `status` leaves `failed`.